"Do not state a test you haven't confirmed" is the rule for cases where the current law on worker classification is uncertain; Claude is told to flag such a jurisdiction for attorney verification instead. The rule closes a research routine that covers every jurisdiction and purpose from intake: find the test or tests now in force, cite the controlling statute, regulation or case, record each rule's effective date and any recent amendment, and verify currency. The routine is Step 2 of the worker-classification skill in the employment-legal plugin of Anthropic's claude-for-legal repository.